**Design note: why SEP-2260 expected little disruption**

SEP-2260 was created on 2026-02-16 as a Standards Track proposal for the Model Context Protocol (MCP) and reached Final status. It turned a recommendation into a requirement. On an SSE stream started by a POST in the Streamable HTTP transport, the JSON-RPC requests and notifications that a server MAY send before its response had been described as messages that SHOULD relate to the originating client request. The proposal changed that word to MUST.

It also named what was no longer allowed. Standalone server push, which had never been explicitly documented or recommended, became explicitly prohibited. This Python background task shows the pattern:

```python
async def background_task():
    while True:
        await asyncio.sleep(60)
        await session.create_message(...)
```

The task tries to start sampling, a server's request for LLM assistance, without any client request context.

The proposal assessed its backward-compatibility impact as minimal to none. Common usage was preserved, because sampling and elicitation (a request for additional user input) stay fully supported within tool execution, resource reading and prompt handling. A search of GitHub turned up a single implementation of the standalone pattern, and it belonged to the SEP author.

Clients were asked for no changes, since they should already process sampling and elicitation in the context of their own outbound requests. Those with out-of-band support gained a possible simplification.

On timing, the proposal was meant as public notice before future MCP protocol versions that will not be compatible with standalone server-initiated requests. It remains a historical record of the accepted design, and the current specification and changelog carry the authoritative requirements.